**`revocation_endpoint` in a gateway's discovery document**

`revocation_endpoint` tells Claude Code where to send stored tokens at sign-out so the gateway can end the session on its side. `/logout` uses it in Claude Code v2.1.275 or later on the developer's machine, and only when the discovery document advertises it on the gateway URL's own scheme, host and port. The request is best effort: local sign-out completes whether or not the endpoint answers. The Claude apps gateway server in the `claude` binary advertises none.